Otto Travel is a plugin listed in the Claude marketplace at claude.com/marketplace/plugins/otto-travel. Its tagline reads "Plan, book, and manage business travel." According to the listing, the plugin lets a user book business flights and hotels right inside Claude, so the reservation is made in the same conversation where the trip is discussed. The page carries an "Add to Claude" link.